**What is Vercel doing on the Claude Marketplace? I thought it was just a place to host websites.**

Websites are part of what it covers, but the listing is broader than that. Vercel appears on the Claude Marketplace under the heading "Agentic Infrastructure | Powered by Claude", and it is presented there as a product for deploying three kinds of things: AI agents, apps, and websites. Its one-line description reads "Deploy AI agents, apps, and websites in seconds with security and governance." The speed, the security and the governance in that line are the listing's own claims about the product. The same listing says Vercel provides agentic infrastructure for every AI agent, app, and website.